Some GoHighLevel requests have nothing to do with deals, and no other installed skill fits them. MakeBox's Sales Pipeline for GoHighLevel plugin for Claude includes a skill described for that case: it can read or change any part of GoHighLevel other than deals, and it can show the user everything MakeBox is able to do there. Its name is `more-gohighlevel-tools`.